For drafting and reviewing email marketing sequences and campaigns, Anthropic's Marketing plugin works with the Klaviyo MCP server. Briefs, style guides and campaign documents are accessed through Notion. Design work is split between two integrations: existing design files and brand assets come from Figma, while creating and editing design assets goes through Canva. Sharing drafts, reports and briefs with teammates is the role of Slack.